An astronomy club's stargazing helper gives Claude its own tools. One refused reply contains a few good sentences, a trailing newline and a tool call. The developer would like another model to carry on from those sentences.

Fallback credit (beta, header `fallback-credit-2026-07-01`) allows a continuation retry: the original messages plus an assistant message built from the refused content, sent with the refusal's credit token and billed at cache read prices. To build that message, drop any `tool_use` blocks and, if the last remaining block is text, strip its trailing whitespace. In the Python SDK:

```python
def continuation(content):
    blocks = [block for block in content if block.type != "tool_use"]
    if blocks and blocks[-1].type == "text":
        blocks[-1] = blocks[-1].model_copy(update={"text": blocks[-1].text.rstrip()})
    return {"role": "assistant", "content": blocks}

retry_messages = [*messages, continuation(response.content)]
```

Send `retry_messages` with `fallback_credit_token` set. Skip this retry when `stop_details.fallback_has_prefill_claim` is `false`.